Aisha consults for several companies that build on the Claude API. She is writing a setup template that has Anthropic push organization events to each client's server, and she needs to know whether every client can adopt it.

Her template relies on organization webhook endpoints, HTTPS URLs registered with `POST /v1/organizations/webhooks` to receive event deliveries. Two conditions limit who can use them. They are in beta, so each request needs the header `anthropic-beta: webhooks-2026-10-07`, and Anthropic turns them on for each organization, with requests returning `404` until that happens. They are also not available to organizations with HIPAA readiness enabled.

Before applying the template, Aisha should check whether the client's organization has HIPAA readiness enabled. Where it does, she leaves the webhook step out.